**Which newer models did Dreams pick up?**

*A teammate says Dreams doesn't cover Claude Fable 5.1 or Claude Sonnet 5.5. True? And has it left preview yet?*

Your teammate's information predates October 1, 2026. On that date, Dreams on Claude Platform added support for three models: Claude Opus 5.5, Claude Fable 5.1, and Claude Sonnet 5.5. Both of the models you asked about were part of that update.

As for its status, Dreams was still labeled a research preview when the three models were added. The October 1 update extended the list of supported models and announced no change to that label.